**Registered address limit (Claude Tag federated access)**

Claude Tag federated access limits each organization to 5 registered addresses. The count is shared: gateway addresses and authorization-server audience addresses are added together, not counted separately. A gateway here means a service you run between Claude and your internal systems that accepts Claude's identity tokens. An organization with 3 gateways registered, for instance, has room for 2 more addresses of either kind.